More than 5 companies in a peer set is the point at which extra statistics rows are added to a comps spreadsheet. Other additions also depend on a need: seasonality justifies showing quarterly alongside last-twelve-months data, a story centered on cash generation justifies FCF (free cash flow) metrics, and a sector can call for its own measures, like Rule of 40 for software-as-a-service businesses. "Add complexity only when needed" is how the comps-analysis skill in Anthropic's financial-services repository states this rule.